**MCP App**

An MCP App is interactive UI that a Claude plugin's MCP connector shows in the conversation. A form and a chart are two examples. The UI sits on the connector, which is the plugin piece that gives Claude access to the developer's product through an MCP server. Like commands and agents, an MCP App is optional.